An endpoint administrator at a retail chain changes the discount in the cost settings for Claude Desktop on 3P (third-party), pushes the profile, and sees the same figures on the Usage page. She edits the per-model rates next, with no effect either.

The place to look is Claude Code's managed settings, which another team maintains. A `modelPricing` setting there takes priority over all three pricing keys of Claude Desktop on 3P, each available since version 1.37937.0:

- `inferenceModelPricingEnabled`, which shows an estimated cost in USD on the Usage page.
- `inferenceModelPricingMultiplier`, which scales every estimated cost.
- `inferenceModelPricing`, which sets per-model rates in place of Anthropic list price.

If `modelPricing` is present, she needs to settle the rates with that team. If it is absent, she should confirm that `inferenceModelPricingEnabled` is on, because the multiplier and the per-model rates are ignored while it is off.